The top-level `usage` fields of a Claude beta Messages API response leave one kind of token use out: the tokens consumed by the server-side request that summarizes a context being closed. A developer who reads only those top-level fields will not see that work. To find it, they look inside the per-iteration breakdown, `usage.iterations`, at the entries of type `compaction`, whose tokens are excluded from the top-level numbers.